**Troubleshooting: a remote approval did nothing and the Claude Code dialog is still open**

**Setting.** You run a two-way Claude Code channel, an MCP server that links a chat app to a session (research preview; Team and Enterprise organizations must enable channels explicitly). It relays permission prompts, each labeled with a request ID, and converts chat replies into allow or deny verdicts.

**Symptom.** You answered a prompt from chat, but the permission dialog in the local terminal is still waiting.

**Cause 1: the reply isn't in verdict form.** The inbound handler tests each message against a pattern such as this TypeScript regex:

```ts
const PERMISSION_REPLY_RE = /^\s*(y|yes|n|no)\s+([a-km-z]{5})\s*$/i
```

It wants `y`, `yes`, `n` or `no`, whitespace, and then five letters from the alphabet that Claude Code uses for IDs, which skips `l`. `yes abcde` and `n abcde` match. `approve it` doesn't, and neither does a bare `yes`. Such text falls through and arrives at Claude as an ordinary chat message. Reply again with the word and the ID.

**Cause 2: the ID matches no open request.** Here the regex succeeded and your server did emit a verdict, but Claude Code found nothing pending under that ID. It drops the verdict silently. Compare what you typed with the ID in the relayed prompt.

**Cause 3: the ID was already used in this session.** The ID may be copied correctly and still be refused if an earlier prompt in the session happened to receive the same one. After an ID repeats, Claude Code discards every channel verdict that carries it, so that a reply intended for one prompt can't approve the other. IDs are five random letters, which makes this rare. Resending won't help, so answer at the terminal.